**The `setup` service under "Your own server certificate"**

The `setup` service is deleted from `docker-compose.yaml` when a Claude Enterprise MCP tunnel on Docker Compose uses the "Your own server certificate" option. Check the server certificate first, and continue only if it passes. Then remove the service and copy the files in from the deployment directory:

```bash
sudo install -m 0600 -o 65532 -g 65532 /path/to/tls.crt /path/to/tls.key data/
```

The deployment runs no setup component and no renewal job, so you renew the certificate before it expires.